**Credit token after a failed fallback request**

The credit token, which a Claude refusal can carry and which is sent with the retry, isn't lost when a fallback request fails during streaming. The client-side refusal fallback middleware (beta) skips the failing entry and moves the token to the next entry in the list. Once every entry has failed, the caller gets the refusal. This rule covers streaming only. For non-streaming calls, what happens after a retry error differs by SDK.